An unpinned plugin marketplace in Claude Desktop on 3P delays a session only briefly when its server is slow or an update fails. The session waits up to 5 seconds for the marketplace's answer and up to 30 seconds in all, then starts with the copy it has. After a check that fails or gets no answer, or a new version that doesn't install, new sessions don't ask that marketplace again for five minutes. In Claude Desktop 19.28495.1 or later, once checks have failed for a day, the **Plugins** page shows "Couldn’t update this marketplace for over a day" under the marketplace, with the reason.